A patent litigator has found three worrying patents while searching from his assistant. Now he wants a chart comparing their claims against his client's product, and he asks whether the same connection can produce it.

With the Patlytics connector, a plugin in the Claude marketplace, that step happens elsewhere. The connector's five tools are read-only and cover search, lookup and listings. Deeper work runs in the Patlytics web app. The Patlytics listing gives these examples of such work: freedom-to-operate opinions, infringement and invalidity claim charts, and patent drafting.

Getting there is direct, because every result from the connector links to the web app. The litigator follows the link from one of the three patents and does the infringement claim chart work in the Patlytics web app.